**Gusto and QuickBooks Payroll compared in the payroll-prep skill**

Anthropic's small-business plugin includes a skill called payroll-prep, which can draw on either Gusto or QuickBooks Payroll. Some of its instructions to Claude apply equally to both systems, and others address a hazard found in only one.

*Rules that are identical for both*

Submission belongs to the owner. Claude's job under the skill is to get the run ready and stop there, and `run_payroll` is never called. The skill states that this holds for QuickBooks Payroll exactly as it holds for Gusto: "a connected payroll system is not permission to run payroll."

Personal data is handled the same way too. Payloads from both systems carry employees' SSNs, dates of birth, home addresses and bank or card numbers. The skill tells Claude to read past those fields and keep them out of the run sheet (the person-by-person summary of hours and pay), the chat and any rendered page.

*The Gusto hazard: replacement values*

Gusto's `update_payroll` tool overwrites existing values. A change expressed as a difference would therefore become the whole figure. The skill's instruction is to work out the new total from `get_payroll`, show the owner the old and new numbers, and send the total.

*The QuickBooks Payroll hazard: unused rates*

One person in QuickBooks Payroll can carry many pay rates, with zero hours recorded on most of them. For that reason the skill tells Claude not to read a rate without checking the hours against it.